**Question:** An employee says she dropped the wrong PDF into a claude.ai chat, removed it and never pressed send. Our logs show it anyway. Bug?

**Answer:** That's expected. File checks, the beta Inference hooks feature for Claude Enterprise, run at the moment of attachment. The file's details go to your organization's AI security server as soon as the member attaches it, without waiting for the message to be sent, so an abandoned draft doesn't prevent the check. Anthropic advises telling members about this timing, and her surprise suggests that your colleagues haven't heard it yet: attaching a file is what shares its details with your server.